Searching the config file for `upstream.tls.include_system_cas` returns nothing, so a developer at a board game publisher is about to paste the dotted string in as a new top-level line for a rulebook server.

In the proxy settings of a Claude Enterprise MCP (Model Context Protocol) tunnel, each dot marks a nested key. The setting is `include_system_cas` inside `tls` inside `upstream`, and `upstream.allowed_ips` is likewise `allowed_ips` inside `upstream`. When an `upstream` key already exists, reuse it and add the new key beneath it:

```yaml
upstream:
  tls:
    include_system_cas: true
```

These settings aren't scoped to one server. Every route, meaning every name-to-server mapping on the tunnel, shares them, so values that the publisher's other servers depend on must survive the edit. The block lives under `gateway.config` in chart values, or in `config/mcp-proxy.yaml` on Docker Compose.